**`<frontend_aesthetics>` as a remedy for generic interfaces**

`<frontend_aesthetics>` is a sample snippet from Anthropic that a developer places in the system prompt to encourage better frontend design. It is offered alongside Claude Opus 4.5 and Claude Opus 4.6, models that build complex, real-world web applications with strong design but, like other models given no guidance, can default to generic patterns. The snippet opens by naming the problem and the goal:

```text
You tend to converge toward generic, "on distribution" outputs. In frontend design, this
creates what users call the "AI slop" aesthetic. Avoid this: make creative, distinctive
frontends that surprise and delight.
```